`REVIEW.md` and `CLAUDE.md` are files that developers commit to a repository to change what Claude Code Review flags, for example to add a check. Developers can do this from GitHub on their own. Other controls are out of their hands: the review level (how thorough reviews are), the **Review runs** setting (when reviews happen), and which repositories get reviews all require asking an Owner or Claude Ship admin of the Claude organization.